Each thread pausing ahead of its next model request is what happens in Claude Managed Agents (beta) when a session's list cost, its consumption priced continuously at public list rates, hits a configured cap. Because the platform does this enforcement, an application has no need to watch usage and halt the session itself, and that approach isn't the recommended one. The cap is a session budget, whose amount is expressed in cents ("500" is $5).